**Design Note: Where Integration Logic Lives in Our Claude Application**

**Context.** Our server runs a chat application built on Claude. It needs access to GitHub now and may need a second outside service later.

**Decision.** We adopt Model Context Protocol (MCP). Our server takes the role of MCP Client, the side that connects to MCP Servers. Those servers are the components that hold tools, prompts and resources.

**Responsibilities for GitHub.**

- *Our server* has two conversation partners: Claude and the GitHub MCP Server.
- *The GitHub MCP Server* holds tools like `get_repos()` and has the direct connection to GitHub's API.
- *GitHub-specific implementation details* are handled entirely by the MCP Server.

**Rationale.** MCP takes the defining and the executing of tools off our server and places both on dedicated, specialized MCP servers. We therefore do not author the GitHub tools ourselves.

**Adding a second service.** One MCP Client can connect to several MCP Servers, so another service means connecting our client to another MCP Server alongside the GitHub one.

**Who writes the servers.** Authorship is open, and anyone can build an MCP server implementation. It is common for the provider of a service to make its own official implementation. AWS, as an illustration, might release an official MCP server carrying tools for its various services. For each new service we will first look for an implementation from the provider.